**Giving unlike jobs unlike tools and prompts**

A reviewer needs only to read files, while a test writer has to add files and run a test command. Copies of a coordinator cannot differ this way in Claude Managed Agents (beta), since each copy has the coordinator's model, system prompt and tools. The answer is to create one agent per skill, choose its model, keep its `system` prompt narrow, enable only the tools it needs, and list its ID beside `self`. In Python, with `reviewer` and `test_writer` already created, the list looks like this:

```python
"predefined_agents": [reviewer.id, test_writer.id, {"type": "self"}]
```

These agents are called dedicated specialists, the third step of roster building.